`contents = "records_transcripts_cases"` belongs in the Terraform module block that creates Enterprise Frontier Safeguards (EFS, beta) buckets for a platform on Google Cloud:

```hcl
contents = "records_transcripts_cases"
```

Keep this line so that you can review possible misuse. With it, the bucket holds Safety Cases, records, and readable text copies of flagged prompts and responses. Records are encrypted copies of prompts and responses.